**What comes back when I post events to a Managed Agents session on Amazon Bedrock? Just a status code?**

More than that. A successful call to Send Events on Amazon Bedrock (`POST /anthropic/v1/sessions/{session_id}/events`, part of the beta Managed Agents API) gives you a `BetaManagedAgentsSendBedrockSessionEvents` object. Its `data` field is an array of `BetaManagedAgentsBedrockInputEvent` objects, which are the events that were successfully sent to the session. If you send one `user.message`, expect a body of the form `{"data": [ ... ]}` with that message inside the array. Read `data` as a record of your own input to the session, as the service returns it.